**Security review question: what does `env -u ANTHROPIC_BASE_URL` in front of our Terraform commands protect against?**

It keeps an admin token from reaching a proxy or gateway. When `ANTHROPIC_BASE_URL` names one, the Anthropic Terraform provider (beta) can send the `org:admin` token there. That token is the organization-level credential used on the Claude API for resources such as service accounts and federation rules.

`env -u` removes the variable for a single command, so the prefix belongs on each Terraform command:

```bash
env -u ANTHROPIC_BASE_URL terraform plan
env -u ANTHROPIC_BASE_URL terraform apply
env -u ANTHROPIC_BASE_URL terraform destroy
```

Keep the prefix in any script or shell that has such a base URL exported and runs Terraform with the admin credential.